**Q: I figured Claude Platform on AWS would support the same models as Amazon Bedrock for the SDK's browser and computer toolsets, so I planned on Claude Mythos 5.1. Is that right?**

They are separate platforms with separate lists, and Claude Platform on AWS has no Claude Mythos model on its list. Mythos 5.1 is supported on Bedrock, but not here.

On Claude Platform on AWS, the browser and computer use toolsets in the Python and TypeScript SDKs are in beta through the Messages API for eleven models: Claude Fable 5.2, Fable 5.1, and Fable 5; Claude Opus 5.6, Opus 5.5, Opus 5, and Opus 4.8; Claude Sonnet 5.6, Sonnet 5.5, and Sonnet 5; and Claude Haiku 5.5. The difference runs the other way as well: Fable 5.2, Opus 5.6, and Sonnet 5.6 appear for Claude Platform on AWS and not for Bedrock.